# Design Note: What Persists After a Managed Agents Webhook Is Handled

This note covers a Python service that receives Claude Managed Agents webhooks, a beta feature on the Claude API and Claude Platform on AWS. A webhook event carries the event type and the ID of the affected resource, and the handler fetches the full object itself. With the Anthropic Python SDK, the handling step for a session that has gone idle looks like this, where `event` is the verified event and `notify_user` is the service's own function:

```python
if event.data.type == "session.status_idled":
    session = client.beta.sessions.retrieve(event.data.id)
    notify_user(session)
return "", 204
```

**State.** The session fetched here is a stateful resource. Its transcript persists until the developer deletes it. Returning `204` acknowledges the delivery and leaves the transcript in place, so a service that wants old transcripts removed has to delete them as a separate step.

**Zero data retention.** Managed Agents is not eligible for zero data retention (ZDR), and webhooks carry the same status. Self-hosted Managed Agents under Legacy ZDR is the single exception.

**Scope.** The data-handling status of Managed Agents applies to three endpoints:

* `/v1/agents`
* `/v1/sessions`
* `/v1/environments`

For these endpoints the status has two parts: not eligible for ZDR, with the self-hosted Legacy ZDR exception, and not eligible for HIPAA. The service's data inventory should list agents and environments under that status along with sessions.